A way back is worked out before anything ships: in Anthropic's sample `enterprise-devops` Claude Code plugin, the rollback strategy is calculated at the very start of the example deployment process. That step closes a list of four, after analyzing deployment requirements, identifying service dependencies and generating a deployment plan. The deployment-orchestrator agent groups these four steps as its Planning phase, phase 1 of five.